Two Claude models sit behind a newsroom's research tool: `claude-sonnet-5-5` for quick lookups and `claude-opus-5-5` for long investigations. The developer is writing tests for declined requests and wonders whether both code paths need a case for every kind of refusal.

Refusals on Claude Platform are classified by a refusal category, and Anthropic's Refusal categories reference lists, for each category value, the models that return it. To scope the tests, go through the values and note which ones name each model that the tool calls. The same reference gives what a value covers and how to handle it, so each test's expected behavior comes from there too. Repeat the lookup when swapping a model or adding a fallback model, meaning a second model that takes over a refused request.